**Worked example: a rooftop equipment job from three inputs**

Suppose that an owner gives Claude a call transcript, a voice memo and photos for one job. The proposal-builder skill in Anthropic's Small Business plugin reduces them to its fixed nine-line summary: Customer, Wants, Scope clear, Scope fuzzy, Constraints, Out of scope, Dates, Budget signal and Gaps. The same nine lines would result from any other mix of inputs.

**The transcript.** The customer says, "Last time we paid around 8." The skill treats a remark like this as the most valuable sentence in a transcript. It belongs on the Budget signal line, which records anything said about money.

**The memo.** The owner says, "call it four units — no, five, there's one on the back roof." Under the skill's rules a self-correction is real, so the count is five, and the back roof deserves a note because the owner nearly missed it. If the tonnage is inaudible at 0:47, Claude flags that timestamp for confirmation and supplies no guess.

**The photo.** The skill's sample write-up reads:

```
Photo 3 shows a Carrier 48TC rooftop unit, nameplate legible, visible rust at
the base pan. Age not determinable from the plate. Roof access appears to be
ladder-only — confirm, because a crane changes the number materially.
```

Make and model, visible condition and access constraints are all things that the skill says photos can establish, along with visible age, obvious obstructions, approximate layout and existing installations. Capacity is not, so the photo cannot settle the missing tonnage. Photos also cannot show code compliance, the state of concealed components, what is behind or above anything, or dimensions without a reference object.